Ahmed manages engineering tooling at a firm that reaches Claude through Amazon Bedrock, and his developers have several MCP (Model Context Protocol) tools configured in Claude Code. He is reviewing how often prompts are served from cache and asks which releases touched it.

Two releases matter to him. Claude Code 2.1.86 improved the prompt cache hit rate for Bedrock, Vertex and Foundry users, and it did so by removing dynamic content from tool descriptions. Earlier, Claude Code 2.1.84 made global system-prompt caching work when `ToolSearch` is enabled, including for users who have MCP tools configured.

The first change applies to the three third-party providers named, Bedrock among them. The second concerns setups with `ToolSearch` turned on, so Ahmed checks whether his developers have it enabled.